Sofia, an independent web developer, already pays for Claude Pro and wants to move up a plan. Her idea is to cancel Pro first and then buy a new subscription from scratch.

Claude has a direct upgrade path from Pro to the Max plan, a paid plan for individual consumers. It takes four steps:

1. Log in to the Claude account.
2. Select "Upgrade to Max."
3. Choose a usage tier, either 5x or 20x.
4. Confirm the upgrade.

Her Pro plan becomes Max immediately. The billing cycle restarts that day, and she pays for a full Max cycle minus a prorated credit for unused Pro time. A subscription bought through Google Play is billed differently: the full price is charged, and the leftover value becomes extra days.